To resume a half-finished quote, a solar-installation estimator tries replaying its log into a fresh agent run: a system note, a customer message and a saved roof-measurement tool result. The creation request does not validate.

The field in play is `initial_events` on CreateSession in Claude Managed Agents (beta header `managed-agents-2026-04-01`), which seeds a new session and starts its loop. It allows two event types only: `user.message` and `user.define_outcome`. A `system.message` is not accepted there, and neither is any tool-result kind, such as `user.custom_tool_result`. Because validation is all-or-nothing, one disallowed entry fails the list.

A valid seed uses the permitted types:

```json
"initial_events": [
  { "type": "user.message", "content": [{ "type": "text", "text": "Roof measures 40 square meters. Finish the quote." }] },
  { "type": "user.define_outcome", "description": "Produce the installation quote", "rubric": { "type": "file", "file_id": "file_01..." } }
]
```

An outcome event requires its `rubric`.